An on-call engineer sees `CrashLoopBackOff` on the pod that runs her organization's Claude Code cloud sessions and starts drafting an incident titled "service can't start".

She should read the output first. The pod is a runner for a Claude Code self-hosted environment (public beta, Team and Enterprise plans), deployed as a Kubernetes Deployment. By default the kubelet waits before restarting it, and the wait grows on each restart up to a ceiling, which supplies the growing delay that a repeatedly exiting runner needs. A runner also exits normally once it has finished its sessions and drained, so one that drains often can show `CrashLoopBackOff` although it is able to start.

This command reads the last run's output from one pod:

```bash
kubectl logs --previous -n claude-runners deploy/claude-runner
```

After a failed start, a `[runner:fatal]` or `error:` line is among the last lines.